**Code review: a helper that predicts redirect URI reviews**

This Python helper, written by our team, predicts what happens when a non-local redirect URI is added to a live Sign in with Claude OAuth app (beta). It calls no Anthropic API. `proven` holds the domains that we have verified with a DNS TXT record.

```python
from urllib.parse import urlparse

def check(new_uri, homepage, proven):
    host = urlparse(new_uri).hostname
    home = urlparse(homepage).hostname
    if host not in proven:
        return "blocked"
    return "no review" if host == home else "review"
```

**1. `www.` is not stripped.** A domain is the hostname minus a leading `www.`, and the app's domain is its homepage's domain. For `https://www.example.com`, compare against `example.com`.

**2. Exact membership is too strict.** Proof of a domain extends to its subdomains, and the domain stays proven. With `example.com` proven, `auth.example.com` should pass.

**3. The homepage is never checked.** A new non-local URI needs two things on a proven domain: itself and the homepage. That holds whether or not a review follows.

**4. Registered URIs are missing from the signature.** No review starts when the new URI falls under the same proven domain as the homepage *or as an already registered redirect URI*. Return `"review"` only for a URI on any other domain, which is the sole redirect URI change that sends a live app back.

**5. Before extending this to other edits, add a review-state input.** While a review is in progress, any redirect URI change requires a proven homepage, and each new non-local URI requires proof too. Registered URIs stay exempt, so don't validate them against `proven`.